Documents fetched by the web fetch tool in the Claude Messages API come without citations unless the request configures them, because the default setting is disabled. A developer who expects citations on fetched documents and sees none should check the tool's entry in `tools`. On `web_fetch_20250910` (name `web_fetch`), the setting that governs this is the optional `citations` field, which takes a `CitationsConfigParam` object or null.